`claude_project_id` is a field in responses from the project tag endpoints, a beta feature for tagging claude.ai projects. There are two kinds of project, classic projects and projects in the new projects experience. When the project belongs to the new projects experience, `claude_project_id` holds that project's `chan_` ID.